Versioning is built into Claude Managed Agents memory stores (beta), the collections of text documents that agents carry across sessions. Whenever one of those documents, called a memory, changes, the platform creates a memory version, and that version is immutable. The accumulated versions serve two purposes for everything the agent writes: they form an audit trail of the changes, and they allow point-in-time recovery of earlier content.